# How to manage user profiles with the Anthropic TypeScript SDK (beta)

User profiles are available in beta under `client.beta.userProfiles` in the Anthropic TypeScript SDK. In the steps below, `client` is an SDK client, `userProfileID` identifies one profile, and `params` stands for the parameter object of each call.

1. **Create a profile.** `create({ ...params })` sends POST /v1/user_profiles and returns a `BetaUserProfile`.
2. **Read or change it.** `retrieve` uses GET and `update` uses POST on /v1/user_profiles/{user_profile_id}. Each takes `userProfileID` first and returns a `BetaUserProfile`.
3. **Create a URL for it.** There are two kinds, and they live in different places. The enrollment URL comes from a method directly on the resource, `createEnrollmentURL`, which posts to /v1/user_profiles/{user_profile_id}/enrollment_url. The action URL comes from the nested `actionURLs` resource, whose `create` method posts to /v1/user_profiles/{user_profile_id}/action_urls.
4. **List or remove profiles.** `list({ ...params })` sends GET /v1/user_profiles and returns a `BetaUserProfilesPageCursor`. `delete` sends DELETE /v1/user_profiles/{user_profile_id} and returns a `BetaDeletedUserProfile`.

```ts
const profile = await client.beta.userProfiles.create({ ...params });
// BetaUserProfile

const enrollment = await client.beta.userProfiles.createEnrollmentURL(userProfileID, { ...params });
// BetaUserProfileEnrollmentURL

const action = await client.beta.userProfiles.actionURLs.create(userProfileID, { ...params });
// BetaUserProfileActionURL

const removed = await client.beta.userProfiles.delete(userProfileID, { ...params });
// BetaDeletedUserProfile
```

Every method above maps to one HTTP request and ends with a `{ ...params }` object. That shape does not carry over to the neighbouring beta Webhooks resource. Its two methods, `client.beta.webhooks.parseUnverified(body)` and `client.beta.webhooks.unwrap(body)`, each take a single `body` argument, and the SDK lists both with the return type `void` and with no HTTP endpoint.